`unreadable` and `not_applicable` are two values of `type` in `purview_sensitivity_labels`, the beta field in which Anthropic's Compliance API reports a file's Microsoft Purview sensitivity labels for Claude Enterprise organizations. With `unreadable`, Anthropic couldn't read a label, for example because the Office file is damaged, password-protected, or in an older format. With `not_applicable`, the file is of a kind that Anthropic doesn't read labels from, such as an image.